When a CDK stack needs to attach policies to an IAM role that a fresh AWS account lacks, the infrastructure can be deployed once without the role and once with it. In the Long-Horizon Coding Agent demo, the orphaned ECR repository from the failed first attempt is removed manually in the AWS console, and then `make deploy-infra AGENTCORE_ROLE_NAME=""` builds the remaining resources. The AgentCore execution role is created manually next, after which a plain `make deploy-infra` attaches the generated policies. The demo's `LEARNINGS.md` calls this procedure a two-pass deployment.